User profiles need an Anthropic organization to live in, and offering zero data retention (ZDR) to your customers on Amazon Bedrock involves sending a user profile ID on their requests. If all of your Claude usage has gone through Amazon Bedrock, your company might not have such an organization yet. In that case, before requesting ZDR access in AWS, ask your admin to sign up for a free account at https://portal.anthropic.com, the Verification Portal, and to choose **Company or organization**. You create the profiles there at a later stage.